Claude Managed Agents accepts image input (vision) on four platforms: the Claude API, Claude Platform on AWS, Claude Models on Google Cloud (Anthropic managed), and Amazon Bedrock. Each of them makes it available for all Claude models. The one restriction among the four belongs to Amazon Bedrock, where Managed Agents takes base64 sources only, meaning the image data is encoded and embedded instead of referenced by URL or by a Files API `file_id`. The other three carry no such condition.